# Comparison: two kinds of policy that can block EFS customer-owned storage

An admin setting up customer-owned storage on Amazon S3 for Enterprise Frontier Safeguards (EFS), now in beta, can be stopped by two unrelated policies. The feature keeps a workspace's Sealed Safety Data in your own bucket.

**An AWS organization policy that refuses Anthropic.** Suspect this one when **Test setup** in the Claude Console says Anthropic could not assume the verify role, yet your AWS setup and the **Connect storage** dialog's command both check out. Every failed check can trace back to that single policy, and the setup files then stay as they are. It can also surface later. Anthropic reruns the **Test setup** checks the first time you select the bucket for a workspace and save, and the Console shows failures in a dialog. A policy changed since the test passed is one possible reason, as is a changed bucket setting, KMS key or IAM role. Another Anthropic organization's use of part of the setup is a separate reason, which extends to the AWS account when roles have fixed names.

**Your organization's policy on Anthropic Human Review.** Here the save fails with an error that EFS needs Anthropic Human Review off, or that Anthropic doesn't offer Human Review of data in your own storage, and nothing changes. The policy must not require Anthropic Human Review. If it does, the **Enterprise Frontier Safeguards** card might read **Ineligible**, and an admin has to change the policy.

Those errors have a second possible cause: turning the review off also needs Anthropic's approval. An Organization Admin accepts the terms, and your Anthropic account team is the contact if no terms are offered. With neither cause present, reload, save again, and contact the team if the error persists.